**Q: Research is hard work, so surely every agent in my Claude Managed Agents multiagent session should run on the big model?**

Most of the delegated part doesn't call for it. In a Managed Agents (beta) multiagent session, a coordinator agent hands pieces of work to other agents, and for research those pieces are mainly searching, reading and extracting. Such work consumes many input tokens but involves little hard reasoning, which makes it a fit for a cheaper model.

Split the roles accordingly. A large coordinator model, such as `claude-opus-5-6`, spends its tokens on planning, checking and synthesis. A smaller current-generation model, such as Claude Haiku 5.5, does the bulk reading, billed at its own model's rates.